A 400 error results when a Claude message thread (an append-only, API-stored conversation) requests threshold compaction with custom `instructions` or without `pause_after_compaction` set to `true`. Setting `trigger` is allowed. On the Claude API, Claude Platform on AWS, and Claude in Microsoft Foundry, threads take only the pausing, instruction-free version of the beta `compact_20260112` edit.

```json
{
  "type": "compact_20260112",
  "trigger": { "type": "input_tokens", "value": 100000 },
  "pause_after_compaction": true
}
```